**Finding the span behind a tool event in Claude Code**

Suppose a logging backend shows an event saying that Claude Code decided on a tool call, or that the call returned a result, and you want to see that call in the trace. Those events are `tool_decision` and `tool_result`, and the span you are after is `claude_code.tool`, which Claude Code exports when its beta OpenTelemetry tracing is enabled. Both the event and the span hold an identifier for the individual tool call, so the join key to use is the `tool_use_id` attribute.